**Q: A coworker told me to flip a phone notification toggle in Claude Code's `/config`, but I don't see anything like it. What's it called?**

The row is labeled **Push when Claude decides**. It is the `/config` entry for the Claude Code setting `agentPushNotifEnabled`, which lets Claude send a push notification to your phone when it judges one worth sending, such as at the end of a long task.

That row is visible only when feature-flag fetching is on. If it is missing from your `/config` list, check whether feature-flag fetching is turned off for you. The key can also be written in any settings file as `{"agentPushNotifEnabled": true}`, although receiving notifications still requires the mobile push notification setup steps.